Results that mattered at the beginning of a long Claude Platform conversation may be irrelevant by its later turns, yet their `tool_result` blocks, the stored tool outputs, keep consuming the context window. A developer in this position wants the old blocks gone and the conversation left running. Trimming them from the history once they have done their job, without restarting, is the purpose of context editing.